Quality probe candidates in a Claude cost-reduction search number two. One is the top-right cell of the model × effort grid, the top tier at high effort. The other is the frontier tier that sits above the grid, run at low effort. Whichever is picked runs as one cell, and the plan marks it as a quality reference that is separate from the cost walk. On a tight budget the probe can be skipped.